**`anthropic-beta` and `betas`: access with conditions attached**

`anthropic-beta` is the request header, and `betas` the matching Claude SDK parameter, that opens up Claude API features and model capabilities before they join the standard API.

```http
anthropic-beta: BETA_FEATURE_NAME
```

Whatever is enabled this way is experimental. It can receive breaking changes, which come with notice, and it can be deprecated or removed. Its rate limits or pricing may differ, and some regions may not offer it.